`manifest.json` (for Claude Code) and `helper-manifest.json` (for the remote server) hold the checksums for the programs that administrators preinstall on Linux hosts for Claude Desktop SSH remote sessions. Verify Anthropic's signature on `manifest.json` first. Then run these commands in the download folder, with `HELPER_BUILD` and `CODE_BUILD` set to the chosen builds:

```bash
jq -r --arg b "$HELPER_BUILD" '.platforms[$b] | "\(.checksum)  claude-ssh.zst\n\(.binarySha256)  server"' helper-manifest.json | sha256sum -c
jq -r --arg b "$CODE_BUILD" '.platforms[$b] | "\(.checksum)  claude"' manifest.json | sha256sum -c
sha256sum server claude
```

Expect `claude-ssh.zst: OK`, `server: OK` and `claude: OK`, then two checksums to keep for comparison on the host. The remote server's manifest is unsigned, so its checksums show only that the copies match what `downloads.claude.ai` served.